Session transcripts and job logs hold the same potentially confidential material as the design outputs: which target a team is working on, which site it chose and what sequences it designed. When a team moves to its own targets, the work volume, image registry and outputs should sit where such material is permitted. The first run differs, since it uses a public target and yields new sequences owned by the user, so nothing in it is sensitive. This advice comes from Anthropic's Binder Gauntlet guide for miniprotein binder design.